The sector seed reference of the S&P Global funding-digest skill says its seeds, the starter companies for each sector, should always be validated as still active and relevant, since companies pivot, merge or shut down. It sets a refresh cadence under which the lists should be reviewed quarterly. AI sector seeds are singled out as changing rapidly because of acquisitions and new entrants.